On a machine that has already fetched its organization's policy, Claude Code enforces most of it right at startup while refreshing in the background. Held back until a fetch succeeds are `managedMcpServers`, `modelPricing`, certain environment variables, and a plugin list's ability to remove, move or disable the built-in guard. If an endpoint-managed source on that machine lists or enables its own plugins, a plugin that only the stored list enables also lacks organization standing for now. What supplies the immediate policy is the cache of server-managed settings.